**Before I try Macaly Cloud, I need to set up a server and a database somewhere for Claude to deploy to, don't I?**

You don't. For the Macaly Cloud plugin, Macaly provides three pieces itself: the cloud development environment, the database and the production hosting. With those supplied, you can build and run your project without setting up servers of your own. You describe the website or web app to Claude, and Claude can create it, save its data in the database and publish it at a shareable URL.